**The connection name "Claude for Government" in Claude Desktop**

"Claude for Government" is the name that Claude Desktop shows for its connection when it is used with Claude for Government. Release 2026.11.10.1 made this change, replacing the earlier label, "Gateway". The rename depends on the app version: it applies on Claude Desktop 2.2553.0 or later.